**Invitations to verification program roles**

An organization can invite someone by email to take on a role in its verification program, and the Claude Compliance API keeps a record when that happens. In the results of `GET /v1/compliance/activities`, the event shows up with the `type` value `verification_program_role_invite_sent`. The organization's application to a verification program is logged separately, as `verification_program_application_created`.

```json
{ "type": "verification_program_role_invite_sent" }
```

Other fields of the record are omitted above.